The operator of a used-camera marketplace keeps a homemade stack alive: a timer, a secrets file, a notes table and three bots that pass listings between them. He wants to retire it while keeping the bill on AWS.

Claude Managed Agents is available on Claude Platform on AWS, Anthropic's platform accessed through an AWS account. It includes agents, environments, sessions, scheduled deployments, credential vaults, memory stores, webhooks, multiagent orchestration and self-hosted sandboxes.

Sessions and self-hosted workers differ from the first-party version in three ways:

- A session runs autonomously, without user events, for up to 6 hours. It then needs reauthentication, which any user-role event provides.
- A session on a self-hosted environment can't attach memory stores and is rejected at creation if it includes one. Cloud environments attach them as usual.
- A self-hosted worker authenticates with AWS IAM (SigV4) or an AWS Console API key, not an environment key.